# Worked example: feeling around the edge of Claude's capabilities

"Feeling around" is the term that Claude Academy's course "AI Fluency for Scientists (beta)" uses for a three-part practice: try something in Claude, see where it stops working, and ask Claude why. Capabilities change all the time, which makes the practice a helpful skill to build. Here a computational biologist named Priya applies it to the question of whether an instruction carries over between chats.

**Try something.** Priya tells Claude in one chat that every answer from now on should be a table. She asks what makes a good first experiment for working in a more AI-fluent way, and receives a table.

**Set up the test.** Claude lets memory be turned off for a single chat only. Priya starts a new chat, sees that memory is on, and turns it off for this chat before she sends her first message, using the directions in the Help Center. The chat is empty and shows none of her earlier messages.

**See where it stops working.** She sends the same question, and the reply is not a table, which is the likely outcome of this test. She has found an edge.

**Ask Claude.** The best first step in troubleshooting with an AI is to state the problem and ask for help, so Priya does that in the same chat. She explains that she requested tables in a different chat, notes that she did not get one here, and asks for a step-by-step guide to getting tables in all future chats. Claude directs her to add a standing instruction in Settings, the answer that learners will probably receive.